Timing a single Claude API request shape does not require launching the application that normally sends it. The Claude API skill's `latency-optimize` workflow, reached through `/claude-api latency-optimize`, includes a script for exactly this case, named `latency_probe.py`. The workflow's spending rule covers it like any other measurement: nothing billed runs without the user's yes, and a budget the user named covers only the runs inside it.